# Pre-launch checklist: fine-grained tool streaming on the Claude Platform

Fine-grained tool streaming sends a tool's input to the client as it is generated, with no server-side buffering or JSON validation. Check each item before shipping it.

**1. The platform is supported.** The feature is stable on all of these:

- Claude API
- Amazon Bedrock
- Amazon Bedrock (bedrock-runtime)
- Claude Platform on AWS
- Claude Models on Google Cloud, Anthropic managed or Google managed
- Microsoft Foundry

**2. The model is supported.**

| Family | Model IDs |
|---|---|
| Fable | `claude-fable-5-2`, `claude-fable-5-1`, `claude-fable-5` |
| Mythos | `claude-mythos-5-2`, `claude-mythos-5-1`, `claude-mythos-5`, `claude-mythos-preview` |
| Opus | `claude-opus-5-6`, `claude-opus-5-5`, `claude-opus-5`, `claude-opus-4-8`, `claude-opus-4-7`, `claude-opus-4-6`, `claude-opus-4-5-20251101` |
| Sonnet | `claude-sonnet-5-6`, `claude-sonnet-5-5`, `claude-sonnet-5`, `claude-sonnet-4-6` |
| Haiku | `claude-haiku-5-5`, `claude-haiku-4-5-20251001` |

**3. Data retention status is understood.** The feature is eligible for zero data retention (ZDR), with restrictions that apply to Covered Models.

**4. Each relevant tool is marked.** The switch works per tool. Every user-defined tool whose input should stream unbuffered needs `eager_input_streaming` set to `true` in its own definition.

**5. The request streams.** The field is one half of the setup, and enabling streaming on the request is the other.

**6. The client tolerates bad JSON.** Since the API doesn't validate this input, confirm that the code accumulates the fragments, guards the parse, and survives a partial or invalid result.